Priya runs engineering for a hardware retailer's support bot. She tried merging its diagnostics specialist into the main agent, and the eval scores dropped. She wants one agent to lead the conversation, but she doesn't want to rewrite the specialist.

Anthropic's single-agent-loop-kit GitHub repository covers this in step 4 of its skill, "Keep a subagent, called as a tool". The step applies to a subagent whose verdict is `as-tool`, and to any subagent that lost its fold comparison. A fold turns a subagent into a skill and tools in the main agent.

The subagent keeps its own context. What changes is how it is reached: the main agent calls it like any other tool, gets a structured result back and stays in charge of the conversation. Since the subagent needs no rewrite, the kit calls this "a safe early step."